**Blue first, red last when storing converted Zoom pixels**

Blue is written first when a Zoom Video SDK frame, already converted from YUV, is copied into bitmap memory. Its byte goes to offset `y * stride + x * 3 + 0`, the green byte follows at `+ 1`, and the red byte comes last at `+ 2`. The Zoom plugin's UI Integration Guide for WinForms explains this BGR sequence as the bitmap format. The bitmap in question is created with `PixelFormat::Format24bppRgb`.